Adding a second agent on Claude Managed Agents does not require describing the sandbox a second time. An agent that writes Word documents and another that builds slide decks each have their own agent config (tools, skills, model, system prompt), yet both can use the same sandbox definition. Sharing works because the sandbox is left out of the agent config and placed in a separate, reusable object: the environment config.